A street-art walking-tour app has three wishes for Claude Opus 5: describe murals from visitors' photos, draw a souvenir poster, and mention works painted at a festival in September 2026.

Only the first works unaided. Claude Opus 5 accepts text and images and returns text, so photo descriptions fit, while a poster image is not among its outputs. The festival falls after May 2026, which is both the training data cutoff and the reliable knowledge cutoff of Claude Opus 5. The reliable knowledge cutoff is the date through which a model's knowledge is most extensive and reliable. The app should supply the festival details in the prompt.

Every model in the current lineup has a later reliable knowledge cutoff: Jun 2026 for Claude Fable 5.2 and Claude Haiku 5.5, and Oct 2026 for Claude Opus 5.6 and Claude Sonnet 5.6.